A platform engineer named Lucía keeps company coding standards in a folder called `shared-config`, next to each project. Every morning she pastes those standards into the Claude Code chat by hand, because granting access to the folder didn't make Claude follow them.

Claude Code's `--add-dir` flag opens directories outside the working directory, but it leaves their memory files, such as the CLAUDE.md instruction file, unloaded by default. Setting the `CLAUDE_CODE_ADDITIONAL_DIRECTORIES_CLAUDE_MD` environment variable makes Claude Code load them:

```bash
CLAUDE_CODE_ADDITIONAL_DIRECTORIES_CLAUDE_MD=1 claude --add-dir ../shared-config
```

Written inline like this in Bash or Zsh, the variable applies to that single launch only. Since Lucía wants it every day, she adds `CLAUDE_CODE_ADDITIONAL_DIRECTORIES_CLAUDE_MD` to the `env` block in `~/.claude/settings.json`, which keeps it on for all of her sessions.